Among the skills in the AWS Agents plugin, listed in the Claude plugin marketplace, are ones for scaffolding agents, meaning setting up an agent's initial structure. This scaffolding is done with Amazon Bedrock AgentCore. The listing names two options alongside AgentCore, Strands and LangGraph, so an agent started through these skills can use either one. Scaffolding is the first item in the plugin's broader set of skills for building, deploying and operating AI agents on AWS.